A university library is building a research helper, and campus IT has already chosen Microsoft Foundry (hosted on Azure). The developer found sample code in which Claude trims retrieved pages with a small program before reading them, and plans to copy its tool version, `web_search_20260318`.

That trimming is called dynamic filtering: with `web_search_20260209` and later, Claude writes and runs code that filters search results before they enter the context window. Microsoft Foundry (hosted on Azure) doesn't offer it, and neither does Claude Models on Google Cloud (Google managed). On these two platforms, web search works through the Messages API on all models, but solely as the basic tool, `web_search_20250305`.

The helper should put `web_search_20250305` in the request's `tools`. Claude can then search the live web, and its answers include citations for sources drawn from the results.